**Why the afternoon run scored lower**

An identical eval scores worse in the afternoon than in the morning, and the extra failures turn out to be 429 and 529 responses from the Claude API that nobody retried. These are transient errors, not model mistakes. Resending immediately in a tight loop is the worse fix, since spend grows unseen and one 429 can bring the whole batch down. The harness should instead pause between tries, vary the pause randomly, and stop at a fixed attempt limit. That policy is jittered backoff with capped attempts.